**Why Claude browses in Chrome for some people and a side panel for others**

Two people can give Claude the same web task without changing any settings and see it handled in different browsers. The difference comes from prior use of the Chrome extension. An existing user of that extension keeps Claude in Chrome as the default, while a person who doesn't use it starts with Claude Desktop's built-in browser.